**Listing the available commands in the Ruby SDK repository**

A contributor who wants to see every command that can be run in the project does not need to pass any task name. Calling `rake` alone prints the runnable commands. In anthropics/anthropic-sdk-ruby, the GitHub repository of the Anthropic SDK for Ruby, CONTRIBUTING.md has the call go through `bundle exec`:

```bash
$ bundle exec rake
```